A shared login profile at a print shop makes every new file private to its owner. A developer there unpacks an agent server for a proof-checking tool, starts the containers, and finds that the server never comes up.

The umask, the shell setting that limits permissions on new files, is the thing to check. When the self-hosted Claude Managed Agents release archive is extracted under a umask stricter than `022`, its binaries lose their execute permission for other users, and the server container in the Docker Compose stack can't start them.

The remedy has two parts: set the umask to `022`, and extract the archive again.

```bash
umask 022
tar -xzf <archive>.tar.gz && cd <archive>/compose
```

Here `<archive>` stands for the archive's name without `.tar.gz`. After the fresh extraction, `docker compose up --build -d` builds and starts the stack.